After Claude left three comments on her first pull request at a new job, Hana waited for it to give a green light or lock the merge. Neither happened, and she asked a colleague whether something was broken.

Nothing was. In Code Review, Claude's managed review service for GitHub pull requests, a review by itself neither approves nor blocks a pull request. It reports findings. The picture changes when the repository has a Claude Approvals policy file. That policy can take a review's result and use it to decide who has to approve the pull request, and it can also change which pull requests get an automatic review. To learn whether Claude's findings affect her approvers, Hana should check whether the repository has a Claude Approvals policy file.